The repository for a comic-lettering tool's agent came up clean, yet a freelancer remembers pasting a publisher's Claude API key into the agent's instructions months ago. A repository is only one place to look when moving Claude API calls out of a Claude Managed Agents (beta) `limited` cloud sandbox. Search the files, repositories, agent prompts and deployments that sessions use, with strings such as `ANTHROPIC_API_KEY` and `sk-ant-`. Check vault credentials as well, looking for API keys from any Claude organization.

Those locations come up again at the end. Once the calls have been moved out of the sandbox, remove from each place every API key that another organization owns, such as the publisher's. Then repeat the original search and confirm two things: no sandbox code makes a call from the list of calls to move, and no other organization's API key remains.